An intern has a background document on a company that profiles two executives, names three rivals and lists five risks, and he wonders whether it is enough to move on to the final report. The input checklist for Task 5 (Report Assembly) of the initiating-coverage skill, in Anthropic's financial-services repository, says it is not. Before assembly, the checklist verifies that the Task 1 company research document exists at 6,000-8,000 words. It looks for management bios of 300-400 words each for 3-4 executives, a competitive analysis covering 5-10 competitors, and a risk assessment covering 8-12 risks. His document falls short on all three counts, and when any verification fails, the skill says to stop and complete the missing task first.